A gateway company resells Claude API access to other developers and wants each customer's own Claude organization to pick up the bill. An engineer writes the step that creates a record for each customer, and every record comes out with the type `application`.

The record is a user profile, and the feature is Linked billing, a Claude Platform beta for the Claude API that connects a customer's organization to one of your profiles. A profile created without `access_type` is an `application` profile, which explains the result.

An organization that resells API access sends one more field when it creates the customer's profile:

```json
"access_type": "passthrough"
```

The gateway adds this field to its profile creation request, alongside the fields it already sends. Then it sends the customer to approve its OAuth app for that profile.